Server certificate validation is Anthropic's side of the certificate work in a Claude Enterprise MCP tunnel. Anthropic checks the certificate presented by the organization's proxy against the organization's certificate authority (CA), and it does this before sending any request to that proxy. The organization handles the other side. It protects the TLS private keys with its own secrets-management controls, and it replaces both the server certificate and the CA in time. The private keys of the CA and of the server certificate stay with the organization.